**Pairing session: shrinking a long chat without editing old turns**

Priya's support assistant, built on the Claude API with the Python SDK, was filling its context window with thinking blocks from earlier turns. She proposed rewriting old turns in her own code before each request.

Marco advised against it. "On models with preserved thinking, a client-side edit to an earlier turn can invalidate the thinking blocks in each assistant turn after it. Server-side context management never invalidates them on those models."

He showed her thinking block clearing, a beta context editing strategy meant for conversations that carry earlier thinking:

```python
response = client.beta.messages.create(
    model="claude-opus-5-6",
    max_tokens=16000,
    messages=[{"role": "user", "content": "Hello"}],
    betas=["context-management-2025-06-27"],
    context_management={
        "edits": [
            {
                "type": "clear_thinking_20251015",
                "keep": {"type": "thinking_turns", "value": 2},
            }
        ]
    },
)
```

"So my message list stays as it is?" she asked. He confirmed that the API does the editing before Claude sees the prompt, and that her copy stays complete.

Priya then asked about prompt caching. Marco explained the trade. Thinking that remains in context keeps the cache valid, so requests can hit it and input token costs drop. Thinking that gets cleared invalidates the cache at the spot where the clearing occurs. The `keep` setting should follow whichever she valued more, cache performance or free space in the context window.

Her sessions were running short of room, so she chose two turns and accepted the cache invalidation.